**When Inputs and Outputs can be used for training**

Explicitly reporting materials to Anthropic, or opting in to training by another route such as the Development Partner Program, are the cases in which Anthropic may train its models on what a commercial customer sends to Claude and receives back. Outside those cases, these Inputs and Outputs stay out of model training. The rule covers Anthropic's commercial products, among them Claude for Work and the Anthropic API, which is where the beta computer use feature is offered.